While reviewing a pull request, Marta, a backend lead at a travel booking firm, sees that a colleague's environment lookup sets no beta header value and asks whether the Managed Agents one has to be added by hand. It does not. The `anthropic_beta_environments` data source in the Anthropic Terraform provider always sends `managed-agents-2026-04-01` in the `anthropic-beta` header.

The optional `betas` argument, a List of String, is for additional values only. Whatever it contains is sent on top of `managed-agents-2026-04-01` and on top of the `betas` set on the provider itself. The header is therefore built from three places: the fixed value, the provider's list and the data source's list.

```hcl
variable "extra_betas" {
  type = list(string)
}

data "anthropic_beta_environments" "all" {
  betas = var.extra_betas
}
```